**Q: What's the method and URL for deleting a Claude project doc via compliance?**

Use the HTTP method DELETE against the path `/v1/compliance/apps/projects/documents/{document_id}` on `https://api.anthropic.com`. That is the Delete project document endpoint of the Claude API's Compliance API. Replace `{document_id}` with the tagged ID of the document you want removed, so a full URL looks like this:

```
DELETE https://api.anthropic.com/v1/compliance/apps/projects/documents/claude_proj_doc_abc123
```

Keep in mind that the call hard-deletes the project document, which means the removal is permanent.